With a four-hour overnight window for its dispatch-notes agent, an ambulance-parts supplier wants to know in advance what could keep the upgraded server from booting.

For self-hosted Claude Managed Agents upgraded from 0.17.0 or earlier, three sign-in and key settings are worth checking first:

- **Plain HTTP:** An `issuer_url`, the address of an identity provider, that starts with `http://` blocks startup until the provider uses HTTPS. The quickstart's mock sign-in provider is exempt.
- **Sample key:** The new release doesn't start if the server API key is still `<pick-a-strong-server-api-key>`, a publicly known value.
- **Shared issuer:** If a provider such as Google or GitHub Actions uses one `issuer_url` for all its customers, certain unsafe `roles` entries stop the server from starting.

A clean start doesn't prove that the `roles` entries are safe, because the check doesn't detect every unsafe entry.